# Troubleshooting: `400` responses when writing Claude Tag domain entries

This entry covers the Claude Tag API (beta, Claude Enterprise organizations only). A domain entry is a rule in a Bundle that allows or blocks the requests selected by its `match` object. When an add, update, or delete returns `400`, first check whether the response has an error code.

**`domain_read_only`.** You tried to update or delete an entry whose `read_only` field is `true`. The API can read such an entry but can't change or remove it. An entry becomes read-only by having a setting that the API can't set, such as a condition (visible in `match.condition`), its own priority, or an approval requirement.

**`domain_limit_exceeded`.** The Bundle already holds 500 domain entries and you tried to add one more. Entries that people added count toward the 500, so the number that your script created can be lower than the Bundle's total. `GET /domains` under the Bundle's URL returns its entries as a paginated list.

**No error code.** Check these possible causes:

1. *An incomplete switch.* The update changed `action` between allow and block but didn't send `ports`, `methods`, and `path_patterns` inside `match`. Resend it with all three alongside the new `action`.
2. *A list of the wrong length.* Every list in `match` needs between 1 and 100 items, so an empty list fails just as a 101-item list does.
3. *A path pattern of the wrong size.* Each pattern must be 1–1,024 bytes long. The limit is measured in bytes, not characters.